A night-shift nurse named Tobias is training for his first half marathon. His runs happen at odd hours, his pace seems to wander, and he cannot tell whether he is improving or just tired. He would like to ask plain questions about his running and get something useful back, including a little encouragement on the bad weeks.

The Strava integration in the Claude marketplace is described for this kind of use. According to its listing, "You'll be able to ask questions about your Strava performance." The listing goes on to say it can help spot training patterns, suggest improvements, or cheer the user on, "or whatever else you can dream up."

For Tobias, that means that after adding it through the listing's "Add to Claude" link, he could ask about patterns across his recent runs, request suggestions for improving, or ask for some cheering on.